**One `key.id`, used twice on the way to a workspace**

Giving an Anthropic workspace a customer-managed encryption key (CMEK) starts with registration, which returns an object whose `id` both later steps need. In the Python SDK, with `key` as the result of `client.beta.organization.external_keys.create`, validation comes second as `client.beta.organization.external_keys.validate(key.id)`. Attachment comes last as `client.beta.organization.workspaces.update("wrkspc_...", external_key_id=key.id)`. This Claude Admin API sequence does not carry over unchanged to Claude Platform on AWS, where validation is absent and the client is a different one.